A security reviewer asking what Anthropic holds for a Slack workspace that is paired with Claude should expect more than conversations. Besides session transcripts and memory notes, Anthropic keeps the token that lets the Claude app read and post in Slack, each member's Slack-to-Claude account link and its tokens, pages that sessions published to claude.ai, bundles and connectors, workspace and channel scopes with their settings, and the instructions and run history of routines (scheduled and run-once tasks). Together these make up what Claude Tag stores per paired workspace.